**Q: I have a working prompt hook in Claude Code. To turn it into an agent hook, do I just change the type and keep everything else, including `continueOnBlock`?**

Mostly, with two differences. Set `type` to `"agent"` so the hook spawns a subagent with tool access, and keep using `$ARGUMENTS` in the prompt text as the placeholder for the hook input JSON:

```json
{
  "type": "agent",
  "prompt": "Verify that all unit tests pass. Run `npm test` and check the results. $ARGUMENTS",
  "timeout": 120
}
```

The fields match those of prompt hooks, except that agent hooks have their own default timeout and have no `continueOnBlock` field, so drop that line. This example also needs an allow rule such as `Bash(npm test *)` to run the tests. Agent hooks are experimental; prefer command hooks for production.